# Three Python mistakes in Linked billing token handling, with corrections

Each case below comes from handling a customer's OAuth tokens under Linked billing, a beta feature of Claude Platform OAuth in which a customer's access token bills only that customer.

## Overwriting the credentials file in place

Opening the live file in an agent's sandbox for writing lets the agent read half a file. Write a new file with mode `0600` and rename it over the old one:

```python
credentials_dir.mkdir(mode=0o700, parents=True, exist_ok=True)
handle, temporary_path = tempfile.mkstemp(dir=credentials_dir)  # mode 0600
with os.fdopen(handle, "w") as temporary_file:
    json.dump(body, temporary_file)
os.replace(temporary_path, credentials_dir / f"{profile}.json")
```

Here `body` is the JSON content of the credentials file.

## Counting expiry from the response

This line starts the clock too late, after the refresh response has arrived:

```python
expires_at = int(time.time()) + response.json()["expires_in"]
```

Expiry counts from when the refresh was sent. Record the time first, and use the matching field for each token:

```python
issued_at = int(time.time())  # before sending the refresh
# ... send the refresh, then parse the response into body ...
expires_at = issued_at + body["expires_in"]
refresh_expires_at = issued_at + body["refresh_token_expires_in"]
```

## Clearing every hold after a suspension

The refresh pattern stores `on_hold` and `hold_reason` with each connection's tokens. `on_hold` set to `True` means the refresh token might have been used, and the reason is `"lost"` or `"invalid_grant"`. Sending such a refresh token again can end the customer's link, so a blanket reset is unsafe. When a suspension ends, only an `invalid_grant` hold is cleared:

```python
if tokens.on_hold and tokens.hold_reason == "invalid_grant":
    save_tokens(connection_id, replace(tokens, on_hold=False, hold_reason=None))
```

In this snippet, `replace` comes from `dataclasses`, and `save_tokens` writes to your secret store.